**Getting an organization plugin to every user without manual installs**

An administrator running Claude Desktop on 3P may want a plugin to arrive for all users on its own, rather than waiting for each person to pick it from the **Plugins** page. For a plugin copied into the system-wide `org-plugins/` directory, the control sits inside the plugin's own folder. Open its manifest at `.claude-plugin/plugin.json` and add the `installationPreference` field with a value that installs automatically, either `"auto_install"` or `"required"`:

```json
"installationPreference": "auto_install"
```